Request size limits for Claude on cloud platforms are smaller than the 128 MB that the first-party Claude API allows for Messages. Amazon Bedrock caps requests at 20 MB, and Claude Models on Google Cloud (Google managed) caps them at 30 MB. Claude Platform on AWS, Claude Models on Google Cloud (Anthropic managed), and Microsoft Foundry each support Messages and Token Counting requests of up to 32 MB. Each platform's documentation gives its current values.